An aggregate score field in eval results is a precomputed summary, and it should not be trusted as the number to report for a Claude API prompt, model or configuration. It can conceal a mean-versus-sum mixup or a per-rep-versus-per-case mixup (reps are repeated runs of a case), and either one can look like a breakthrough. Recalculate the headline yourself from the per-case `grade` values in the raw rows.